**A contract over time with the Commercial Legal plugin**

The Commercial Legal plugin for Claude supports a contract at several points in its life. The sequence below shows where different parts apply.

**Before signature.** The plugin reviews the contract. Beyond the review, it can route an escalation to the right approver and turn the review into a summary for business stakeholders.

**Shortly after signature.** If the signed agreement contains playbook deviations, meaning departures from the team's clause positions, the deal-debrief agent surfaces it. The agent's default schedule is weekly, on Monday morning. It prompts the attorney to log the context while memory of the deal is still fresh.

**After amendments.** The amendment-history component traces how the contract has changed from the base agreement through all its amendments. A user can ask for an overall summary of changes over time, or for a provision trace focused on a particular clause.

**As renewal approaches.** The plugin tracks renewals and cancel-by deadlines before they are missed. Its renewal-watcher agent runs on a schedule, weekly by default, checks the renewal register and posts upcoming items. The destination is the channel named in this configuration file:

```
~/.claude/plugins/config/claude-for-legal/commercial-legal/CLAUDE.md
```